**Ending purchase sharing from a linked retail account**

When a shopper no longer wants a brand to receive purchases from a retail account linked through Subtotal, the shopper can have Claude stop that brand from receiving them. Disconnecting the account is the other available action. Before carrying out either one, Claude asks the shopper for confirmation, according to the Claude marketplace listing for the plugin that provides both actions, Subtotal: For Shoppers.